**Checks before a Zoom bot starts raw recording**

Three conditions must hold before a Meeting SDK bot begins raw recording in the Zoom plugin's C++ pattern: the status is `MEETING_STATUS_INMEETING`, `GetMeetingRecordingController()` returns a controller, and `CanStartRawRecording()` returns `SDKERR_SUCCESS`. Any other status ends the handler silently. A missing controller throws `recording_controller_unavailable`, and the remaining failures throw as shown here, where `recordCtrl` is the controller:

```cpp
if (recordCtrl->CanStartRawRecording() != SDKERR_SUCCESS) {
    throw std::runtime_error("raw_recording_not_permitted");
}

SDKError err = recordCtrl->StartRawRecording();
if (err != SDKERR_SUCCESS) {
    throw std::runtime_error("start_raw_recording_failed");
}
```

The plugin's meeting-bots guide places this logic in `onMeetingStatusChanged`.